# Troubleshooting `mcp_tool` hooks in Claude Code

An `mcp_tool` hook calls a tool on a configured MCP server when a Claude Code event fires. These entries cover the ways it can misbehave.

**The tool reported an error, but the action still ran.** A tool result with `isError: true` produces only a non-blocking error, and execution continues. Add `onFailure: "block"` to the hook if such a result should stop the action.

**The hook "gave no verdict".** Claude Code could not read the answer because it was too large. One form of the error reads:

```text
MCP tool "security_scan" on server "my_server" gave no answer that could be read, because a message from the server was too large, so this hook gave no verdict. If this keeps happening, the tool must send a smaller answer.
```

The other form says the tool "answered without its text". On `PreToolUse`, the tool call under inspection is refused. On other events, including `UserPromptSubmit`, `PostToolUse` and `Stop`, the error does not block. When it recurs, make the tool return less data, or change the hook's `tool` or `input` so the answer shrinks.

**The hook fails against a server marked `cached`.** Such a server connects at the moment the hook calls its tool, and the hook fails if the server isn't connected then. Hooks never begin an OAuth flow, so authenticate the server from `/mcp` beforehand.

**The tool is never called at startup.** Check the debug log for this line, or the same line naming `Setup`:

```text
mcp_tool hooks are not available for the 'SessionStart' hook event (no MCP client context)
```

`SessionStart` at launch, including with `--continue` or `--resume`, and every `Setup` event fire before MCP servers are available to hooks, so Claude Code skips the call.